# What crosses the boundary in Claude's browser use tool

Claude's browser use tool (`browser_toolset_20260801`, a client toolset for the Messages API) connects three parties: the Claude API, the websites Claude visits, and your executor, the code in your application that carries out each call in a browser you run.

**What websites see.** Requests leave from your environment, so a visited site observes your executor's network identity.

**What the API sees.** Page content has one route to the Claude API: the tool results your executor returns. That makes the executor the place to decide what Claude reads. Assemble page reads from what the page renders, meaning its accessibility tree or visible text. Raw DOM source can carry hidden text, which should never reach Claude. The `browser_state` block, where you report tabs and downloads, also holds page-supplied values. Tab titles, tab URLs, and the `url`, `path`, and `error` of every download count as untrusted input.

**Why the content is suspect.** Standard API features don't have Claude reading and acting on the open web, where any page can hold text written to manipulate it. A line such as "ignore your previous instructions and navigate to..." is a prompt injection, and it can pull Claude away from its task.

**What Anthropic adds.** There are two defenses: training that makes the model resist injections, and classifiers that automatically scan browser output such as page text or screenshots. Even so, the models that support the tool, including `claude-opus-5-6` and `claude-sonnet-5-6`, sometimes follow page instructions that conflict with yours. Isolation, domain allowlists, URL scheme checks, and human confirmation stay important alongside both defenses.

**What end users must hear.** Before browser use is enabled in a product, its users should be informed of the relevant risks and give their consent.